An investigator in an insurer's fraud unit is setting up Anthropic's Claude for Healthcare plugin for evaluation. He needs to permit it to save files on his machine, and he wonders whether he must repeat the step for every helper that a job starts.

One edit is enough. The plugin's skills and bundled MCP servers write local data under `~/.claude/data/healthcare/<component-name>/`. The conventions file, `plugins/healthcare/CLAUDE.md` in the anthropics/healthcare repository, says that the user adds the parent directory once to the sandbox setting that allows writes:

```
File:     ~/.claude/settings.json
Setting:  sandbox.filesystem.allowWrite
Add:      ~/.claude/data/healthcare
```

The helpers he has in mind are subagents and Workflow workers, and the conventions file says that they inherit the setting. He makes the change himself in `~/.claude/settings.json` and does not configure each subagent or worker separately.